**Q: Right now I call Claude twice, once for the text and once to look at a header. That feels wasteful. One request for both in TypeScript?**

A single call is enough. In the Anthropic TypeScript SDK, chain `.withResponse()` onto `client.messages.create()`. It resolves to an object with two properties: `data`, the parsed message, and `response`, the raw `Response` from `fetch()`. Destructure them under names that you like:

```typescript
const { data: message, response: raw } = await client.messages
  .create({
    max_tokens: 1024,
    messages: [{ role: "user", content: "Hello, Claude" }],
    model: "claude-opus-5-6"
  })
  .withResponse();

console.log(raw.headers.get("X-My-Header"));
console.log(message.content);
```

Here `raw.headers.get()` reads any HTTP header by name, and `message.content` holds Claude's reply. If the API returns an error status, the call throws an `APIError`. With `stream: true`, `data` is the unread stream instead of a parsed message.